Issuing a legal hold on a new matter is the user's act in Anthropic's litigation-legal plugin, published in the claude-for-legal GitHub repository. The intake step has a narrower job: if the hold is missing, it raises a flag so that the gap is visible to counsel. This division, with the skill flagging and the user issuing, is one of the limits written into the `/matter-intake` skill.